modelcontextprotocol/ext-skills is the GitHub repository that holds the Model Context Protocol (MCP) Skills extension specification together with the documents of the Skills Over MCP Working Group. Those documents include an implementations document at `docs/implementations.md`, a decision log at `docs/decisions.md` that tracks changes to the extension, and archived design work under `docs/archive`.